**`null` in the Update Service Account body (Claude API, beta)**

Update Service Account accepts `null` for both of its body parameters, but the meaning depends on the field. With `description: null`, the description of the service account (a named non-human identity in an organization) is cleared and stored as an empty string. With `organization_role: null`, the org-level role is left unchanged. The body below therefore empties the description and keeps the role:

```json
{
  "description": null,
  "organization_role": null
}
```